To refresh a plugin marketplace's pinned SHAs on a schedule, a workflow can follow the README example that uses the cron expression `'23 7 * * *'` together with `workflow_dispatch`. The job checks out the repository and then calls the refresh action:

```yaml
      - uses: actions/checkout@v4
      - uses: anthropics/claude-plugins-community/.github/actions/bump-plugin-shas@<PINNED-SHA>
```

Replace `<PINNED-SHA>` with a commit SHA. "Always pin to a commit SHA, never `@main`" is the instruction given in the README for this action, `bump-plugin-shas`.